A nightly price-alert job at a used-car marketplace was archived two weeks ago, yet the backup being restored into self-hosted Claude Managed Agents predates that change. Scheduled deployments follow the schedules saved in the backup, regardless of any later archiving, pausing or editing. For a backup taken on 0.20.0 or later, pause them all before starting the server.

On Kubernetes, connected to `<database>` as `<role>`:

```sql
UPDATE deployments SET paused = TRUE, next_run_at = NULL
  WHERE archived_at IS NULL AND NOT paused RETURNING id;
```

On Docker Compose, from the old Compose directory:

```bash
docker compose exec -T postgres sh -c 'psql -U "$POSTGRES_USER" -d "$POSTGRES_DB" \
    -c "UPDATE deployments SET paused = TRUE, next_run_at = NULL WHERE archived_at IS NULL AND NOT paused RETURNING id"'
```

The output lists the IDs that were paused, so save it.